# Briefing: cosmetic and breaking defects in the re:Invent 2025 coding agent demo

**Subject.** Anthropic's `riv2025-long-horizon-coding-agent-demo` is an agent system that builds applications from GitHub issues on AWS Bedrock AgentCore. The repository is archived and receives no further fixes. Its LEARNINGS.md states that hardcoded values and structural issues must be changed before anyone besides the original author can use the repository. It describes all of them as configuration-level fixes that need no logic changes.

**Harmless.** The streaming parser in `invoke_agent.py` printed "Warning: Error processing response stream: a bytes-like object is required, not 'str'" on an `invoke_agent_runtime` call. LEARNINGS.md blames a bytes vs. str bug in the boto3 streaming event handler and calls the warning "misleading but harmless", since the invocation returns HTTP 200 and the container runs asynchronously.

**Cosmetic but on the list of required changes.** Three places in `bedrock_entrypoint.py` default `AGENT_RUNTIME_ARN`, the AWS identifier of the runtime, to the original author's account and runtime ID. The visible result is an incorrect Runtime ARN in the "Agent Session Started" comment on GitHub.

**Breaking.** LEARNINGS.md audits every one of the five GitHub Actions workflow files, and each item labeled **[must fix]** breaks its workflow for any new deployment. The workflow `stop-agent-on-close.yml` shows the pattern with four such items:

- The top-level `env.AWS_REGION` is fixed at `us-east-1`.
- The inline Python `AGENT_ARN` string includes a literal account number and region.
- `os.environ.get('AGENTCORE_AGENT_ID', ...)` defaults to the original runtime ID.
- The boto3 client sets `region_name='us-east-1'` and disregards `env.AWS_REGION`.